A build dashboard uses async tools on the Claude Messages API, where slow calls run in background threads and report later. When the loop stops, the developer wants every call accounted for. Anthropic's async tool loop tutorial does this in Python:

```python
def end_running_calls() -> None:
    unsent = take_finished(0)
    stopped_text = (
        "This tool call was stopped before it finished. Its outcome is unknown."
    )
    for tool_use_id in running:
        unsent.append(
            {
                "type": "tool_result",
                "tool_use_id": tool_use_id,
                "content": f"{packages[tool_use_id]}: {stopped_text}",
                "status": "failed",
            }
        )
    running.clear()
    packages.clear()
    stop.set()
    executor.shutdown(wait=False, cancel_futures=True)
    if unsent:
        add_results(unsent)
```

The helpers belong to the program, not the SDK. `take_finished(0)` gathers final results not yet sent, without waiting. Each call left in `running` gets a `failed` result that opens with its package name from `packages`. After both collections are cleared, `stop.set()` and the executor shutdown halt the work, and `add_results` stores any results in the conversation history, `messages`.